**Q: I passed a meeting identifier to one of the Zoom MCP tools in Claude and got a bare `404` back. What should I try next?**

Look the target up again. The error reference in the Zoom plugin's `zoom-mcp` skill describes a `404` as a possible downstream resource-not-found response. The word "possible" is the skill's own, so a missing resource is a candidate cause rather than a certain one.

Its fix is to re-discover the target with `search_meetings` or `recordings_list`, the two tools that begin the skill's retrieval workflows. The first returns meetings to choose from, and the second lists a user's cloud recordings. The skill keeps its full error reference in `references/error-codes.md`.